**I thought a dream in Claude Managed Agents only removed duplicates from memory. Why would it need session transcripts?**

Deduplication was one of three results. In the Dreams research preview announced on May 6, 2026, a dream read two inputs: an existing memory store and past session transcripts. From them it produced a reorganized output memory store with duplicates merged, stale entries replaced, and new insights surfaced.

So a dream went beyond trimming repeats, because it considered past sessions alongside the stored memories. At that release, trying it required requesting access, and dream endpoints were gated by the `dreaming-2026-04-21` beta header.